An engineer at a museum builds a visitor assistant that needs the same long collection catalogue and the same house instructions for every question. Sending all of that text again with each request feels slow and wasteful to him.

Prompt caching on the Anthropic API is meant for this case. It lets developers store frequently accessed context, such as large documents, instructions or examples, and reuse it between API calls. Claude keeps working knowledge of that material without the same information being sent with each request. In its March 13, 2025 announcement of token-saving updates for Claude 3.7 Sonnet, Anthropic said prompt caching reduces costs by up to 90% and latency by up to 85% for long prompts. Both numbers are upper bounds, and Anthropic tied them to long prompts, which describes the engineer's catalogue well.